**Q: Does the compliance skill in Claude for Financial Advisors only check things I've already written?**

No. The `compliance` skill in the Claude for Financial Advisors plugin can write a client-facing message or material as well as review one. In both cases it works to the SEC rules that govern investment advisers. The formats it handles include emails, letters, newsletters, social posts, website copy, presentations, reports and proposals. You could ask it to draft a client newsletter or hand it a finished proposal for review. Keep in mind that the plugin is for financial professional use only and is not investment, legal, or tax advice.